A QA engineer at a language-school startup has to confirm that a newer Zoom release won't break live classes, and he needs a test plan that goes beyond the automated suite.

The SDK Upgrade Guide in the partner-built Zoom plugin, in Anthropic's knowledge-work-plugins GitHub repository, shows a testing routine. It creates an upgrade branch, installs the latest `@zoom/meetingsdk` package, runs the tests, and then lists features to check by hand:

```bash
# Create upgrade branch
git checkout -b sdk-upgrade-v3

# Update package
npm install @zoom/meetingsdk@latest

# Run tests
npm test
```

The branch name `sdk-upgrade-v3` is the guide's example. After `npm test`, the manual checks cover joining a meeting, audio and video functionality, screen sharing, recording and custom UI features. Recording is marked "if used", so he tests it only if the school's app records classes.